"Our page doesn't look like the instructions," an engineer at a ski resort tells the organization's Owner. The resort linked its lift-maintenance MCP server to claude.ai earlier, and he now plans a Docker Compose deployment on a new Linux host. The Owner opens the existing link's page and finds nowhere to make the token he asked for.

This points to a research preview MCP tunnel. In Claude Enterprise, any one of these signs on the tunnel's page in claude.ai identifies it:

- a **Beta** badge
- **Beta token**
- no **Connect tokens** section

The resort's page matches the third sign. A research preview tunnel has its own upgrade procedure, titled "Upgrading from research preview." The engineer reads that procedure first, before starting the Docker Compose setup of the tunnel stack, the software deployed on the host.